Grant admin consent for the tenant, a button on the API permissions page of an Entra app registration, is the finishing step whenever a customer sets up its own app for the Claude Office add-in. The claude-for-msft-365-install plugin requires it in all use cases: Outlook (Graph), gateway or bootstrap authentication, keyless direct Foundry access and Bedrock WIF. Skipping it means that every user sees a consent prompt, or is blocked if user consent is disabled.